A staff portal that hosts the merchant agent from Anthropic's `commerce-agents` repository on the Messages API needs a loop that produces events it can render. For every turn, that loop prefetches merchant context and memory facts, streams the model's output, and runs the tool calls concurrently by way of `merchant_agent.executor`. The static prompt and tool array are not rebuilt per turn, because they are assembled once. The class that does this work is `MerchantAgent`, from the package `merchant_agent_runtime`, whose files are under `merchant-agent/runtime-messages-api`.